Image resizing and tool search, two input-trimming levers on Claude Platform, added savings on top of prompt caching when Anthropic measured them on an earlier Claude model. The workload was an issue-triage agent that went through 20 real bug reports, screenshots included, from a public repository. A longer variant of the same job used 2.6 times the tokens. With caching already on, trimming the input brought down the cost of both runs.